**Worked example: taking a year-end appeal through the Claude for Nonprofits staff webinar**

Suppose a staff member at a nonprofit has a year-end appeal due and watches Anthropic's webinar "Claude for Nonprofits: A Staff Guide to Making Claude Useful on Day One." The path below follows what the webinar's page describes.

1. **She brings the appeal.** The webinar asks each attendee to bring whichever piece is due, and its page names the year-end appeal as that piece for most people.

2. **She does the first step with the session.** The demonstration uses a made-up nonprofit's data, and attendees carry out the first step alongside it.

3. **She gives Claude her context one time.** The session teaches her to tell Claude where her things live and how her organization writes. Her next draft is then meant to start from that context instead of a blank page. She also hears what memory does and doesn't keep.

4. **She sees the skills at work.** The page says the Claude for Nonprofits skills are already in her account. They take the piece that is due from a plan to a checked draft in the organization's voice, and the session demonstrates this on a GivingTuesday appeal.

Had her deadline been a grant report or a board update, the page says the same plan-to-draft pattern would apply.